`No such file or directory` and `no valid OpenPGP data found` are two errors that `gpg --show-keys /usr/share/keyrings/claude-desktop-archive-keyring.asc` can print during setup of the Claude desktop app on Linux (beta). Either one means the signing key download failed or returned the wrong content. The fix is to confirm that the network can reach `downloads.claude.ai`, download the key again, and rerun the `gpg` check:

```bash
sudo curl -fsSLo /usr/share/keyrings/claude-desktop-archive-keyring.asc https://downloads.claude.ai/claude-desktop/key.asc
gpg --show-keys /usr/share/keyrings/claude-desktop-archive-keyring.asc
```